A landscape designer named Tobias works with Claude on a garden plan that changes as the client changes her mind. In March she wanted gravel paths, and in April she wanted brick. Tobias wonders whether an assistant that remembers things would end up stuck with the outdated version.

Mem0, a persistent memory plugin listed on the Claude marketplace, covers both keeping information and revising it. With Mem0 connected, Claude can store three kinds of things that the listing names: user preferences, project context and conversation history. As new information comes in, Claude can search those memories, update them or forget them. For Tobias, the gravel decision is project context that Claude can store. When brick replaces it, Claude can find the earlier memory and update it, or forget it if it no longer applies.